**I thought everything contributed to MCP falls under one open source license. Which is it?**

There are two, and the kind of contribution determines which one applies. In the Model Context Protocol (MCP) project, code and specifications are licensed under Apache-2.0, and other documentation is licensed under CC-BY-4.0.

The detail that's easy to miss is where the specification falls. It is written text, but it is grouped with code under Apache-2.0 and not with the rest of the documentation. A fix to the MCP specification or a code change therefore comes under Apache-2.0, while a contribution to documentation that isn't a specification, such as a guide, comes under CC-BY-4.0.